Moving a Jira Cloud issue from one project to another can change the key it is known by, so a stored value like `PROJ-123` is not a permanent reference. The jira-api skill from Anthropic's `claude-tag-plugins` repository points out that most REST API endpoints, though not necessarily all, take either form of identifier. The one that stays stable through such a move is the issue's numeric `id`.

```
GET /rest/api/3/issue/PROJ-123/worklog
GET /rest/api/3/issue/10001/worklog
```